A knitting-pattern shop is writing a new feature: a designer uploads a rough pattern, and Claude reformats it using the shop's packaged formatting instructions. The developer is copying from an old sample that sets two opt-in headers and wonders whether fresh code needs them.

On the Claude API it needs neither. As of August 19, 2026, a Messages API request could reference an uploaded file without `files-api-2025-04-14`, because the Files API left beta that day. The same request could load Agent Skills, the mechanism for the shop's packaged instructions, through the `container` parameter without `skills-2025-10-02`. The Skills API at `/v1/skills` left beta on that date too.

Older code that still sent the Skills header continued to work unchanged. The Files header differed in one respect: on `/v1/files` requests, sending it returned the previous response format, so removing it there also changes what comes back.